A newer Claude model can look more expensive than it is when the comparison is made token by token, since Claude 4.7 and later models need about 30% more tokens to cover the same text. Anthropic's coding benchmarks found no upgrade within a family that solved fewer tasks. Most lowered the price of a success, while some, including Claude Opus 5 over Claude Opus 4.8 on SWE-bench Pro problems, raised it and solved more. The metric that shows this is cost per solved task.